Weeks after a review with the Hendersons, an advisor wants to find the exact set of holdings behind the risk figures she showed them. Her library in the portfolio analytics platform (for example BlackRock Advisor Center) has many entries, so she needs to know what to look for.

If the `/pre-meeting` skill of Anthropic's Claude for Financial Advisors plugin built a new portfolio for that prep, it told Claude to save it as a saved household under a fixed pattern:

```
"{Household Name} — Pre-Meeting {YYYY-MM-DD}"
```

An entry might read "Henderson Family — Pre-Meeting 2026-06-24". Each part has a job: the household name lets the advisor find it, the skill's name shows what produced it, and the date keeps it as the record of that particular prep. Claude is told never to write over an earlier one.